For a language-tutoring app, a developer has been appending a fake student message, "Please summarize our lesson so far," to shorten long sessions. The made-up message clutters the lesson transcript.

The Claude API offers a direct route through on-demand compaction, which is in beta. The conversation goes into `messages` just as it currently stands, and one extra field asks for the summary:

```json
"compaction": {"type": "summarize"}
```

The request also needs the `compact-2026-09-04` beta header. A compaction request sits apart from the conversation's turns: it is its own call, and Claude returns a summary where a reply would normally be. The tutoring app can drop the fake message, send the lesson unchanged with the `compaction` parameter, and carry on from the block that comes back.